Marta leads a platform team that is moving Claude Code sessions onto its own machines. Her architecture sketch shows a gateway inside the company network with no lines leaving it, because she assumes that hosting the gateway keeps everything local.

The gateway she is drawing is Claude Code's self-hosted Agent Proxy. It does run in her network, but some data from the sessions' requests still reaches Anthropic, so the sketch needs outbound lines, including these three:

- **API calls**: model calls, claude.ai connector calls, token redemption, and the session's transcript of what Claude reads and writes.
- **Checks**: descriptions of requests, which the proxy sends before it forwards those requests.
- **Relayed GitHub traffic**: this applies in sessions that use Anthropic-managed git.

Marta adds the three lines and marks the GitHub one as depending on Anthropic-managed git.